**We merged a pull request that changes how our product behaves. Does the GitBook plugin for Claude need a finished docs draft before it can document that?**

No draft is required. The plugin's `document-code-change` skill automatically documents a change in your product's code, and it accepts several starting points. You can point it at a ticket, a pull request, a thread, or context that you paste in. An existing docs draft is also accepted, but it is only one of those five options, so the pull request you merged is a valid input for the skill.